**Q: We can't avoid it: several people have to use one computer login for Claude Desktop. What should I tell them to do?**

Ask each person to choose **Log out** from the account menu when they finish. That way the next person signs in with their own Claude account rather than continuing under someone else's.

Be clear with them about the limit. In an Enterprise Admin Console deployment, Claude Desktop keeps conversation history per computer login and organization, and **Log out** doesn't delete it. Members of your organization on that shared login will still see one another's conversations. Separate computer logins for each user remain the recommended setup.